An unfinished Helm rollout of a Claude Enterprise MCP tunnel is an urgent problem. The old pods serve only until they restart, so the correction has to happen immediately. Diagnosis starts with the status of one of the new pods, because each status has its own fix. `Pending` calls for checking room in the cluster, `CreateContainerConfigError` points to the connect token Secret, and `CrashLoopBackOff` sends you to the previous container logs.